**Claude Sonnet 4.6 support in Claude Code**

Claude Sonnet 4.6 gained support in Claude Code with version 2.1.45, released on February 17, 2026. The model was listed among that version's additions, alongside the `spinnerTipsOverride` setting and the SDK types `SDKRateLimitInfo` and `SDKRateLimitEvent`. The installed Claude Code version can be checked with this command:

```
claude --version
```